A florist has sketched an ordering app on paper for two years but has never written a line of code, and she wonders whether any tool exists for someone like her. Replit is aimed at that case. It is an agentic software creation platform, meaning an AI agent does the building while the user describes what they want in natural language. Replit uses Claude on Google Cloud's Agent Platform to help anyone build and deploy software applications without coding experience. Anthropic's customer case study lists Replit as a small software company located in North America, with the Claude Platform as the product it uses and Google as the partner. For the florist, this means both building the app and deploying it fall within what Replit is meant to handle.